`memory_store` is a resource type that can appear among the resources of a Claude Managed Agents session, and an entry of this type has no `id`. PHP code that iterates over `data` from the Claude SDK's beta call `$client->beta->sessions->resources->list($session->id)` should therefore test `$entry->type` first and skip such entries before touching `$entry->id`.

```php
$listed = $client->beta->sessions->resources->list($session->id);
foreach ($listed->data as $entry) {
    if ($entry->type === 'memory_store') continue; // has no id
    echo "{$entry->id} {$entry->type}\n";
}
```